**Q: New to MCP Apps. Any design tip for the moment Claude asks users to confirm opening a link?**

Give users enough context in your app's UI that they recognize the address they're shown. When an MCP App sends a `ui/open-link` request for a web URL, Claude's **Open external link** modal displays the destination URL and waits for confirmation. If the interface has already made clear where the link leads, for example a button labeled as opening the documentation at `docs.example.com`, the URL in the modal will look familiar. This applies even to Connectors Directory connectors with an allowlist, since unlisted web destinations still show the modal and requests without a real user gesture don't bypass it.